**Which Claude API savings leave quality alone?**

*Short list, please. I can't afford a regression in output.*

Five levers on the Claude API count as free wins, the term for changes that reduce what you pay without reducing output quality:

- Prompt caching
- Input-token hygiene, which includes a prompt audit (a review of prompts, skills and tool descriptions)
- Loop hygiene
- Output-token hygiene
- Batch processing

These are the ones to work through first. Note that "free" refers to quality and makes no promise about speed: batch processing adds latency. Budgets, effort, model choice and multi-model architectures are absent from the list because they trade intelligence for cost.